Advisor and fallback model names in your Messages API code can need changing for Claude Opus 5.6. From Claude Sonnet 5.5 or Claude Sonnet 5.6, replace any Sonnet model that you name in either role. The permitted fallback models, used to retry a refused request, are `claude-opus-5-5`, `claude-opus-5`, and `claude-opus-4-8`. From Claude Opus 4.8, 4.7, 4.6, or Claude Sonnet 5, use a supported advisor with the advisor tool, and expect its advice to be encrypted.